The Claude Code Analytics API, part of Anthropic's Admin API, supports developer productivity analysis. It tracks sessions, lines of code added, lines of code removed, commits, and pull requests created using Claude Code. Alongside those counts it reports tool usage metrics: acceptance and rejection rates for four Claude Code tools, namely Edit, MultiEdit, Write and NotebookEdit.